**A teammate said our Claude Opus 5.5 agent could run in some quicker mode. We use Managed Agents through the Python SDK. Where would I even put that?**

Your teammate means fast mode, and the setting is `speed` inside the agent's `model` object. On Claude Managed Agents (beta), pass `model` as an object containing the model `id` and `"speed": "fast"`:

```python
agent = client.beta.agents.create(
    name="Coding Assistant",
    model={"id": "claude-opus-5-5", "speed": "fast"},
    system="You are a helpful coding agent.",
)
```

Check two things before you roll it out. First, the model must be one that supports fast mode on Claude Managed Agents, so don't assume another model ID will work in place of `claude-opus-5-5`. Second, fast mode has premium pricing, which makes turning it on a cost decision as well as a configuration change.